**Test Plan: Staging a Compliance API Integration in Two Phases**

**Phase 1: Activity Feed only.** The Activity Feed is the Compliance API's log of organization events, and testing it needs no Claude Enterprise organization.

*Setup.* An organization admin enables the Compliance API on an eligible standalone Claude Console test organization, then creates a new Admin API key for the queries.

*Entry check.* Open `platform.claude.com/data-controls/compliance`. A page-not-found error, or a page without the **Compliance API** section, means that the organization is not eligible for self-service enablement.

*Assertions.*
- Activities come back newest first.
- Activities with equal `created_at` values are ordered by activity ID.
- The client keeps paging forward by `before_id` until `has_more` is `false`.
- The client takes `first_id` from that last response as its new cursor.

**Phase 2: every endpoint.** This phase needs a Claude Enterprise sandbox organization and a Claude Console organization linked under the same parent.

*Setup.*
1. Ask your Anthropic representative to provision the Claude Enterprise sandbox. On an existing Claude Enterprise organization, the primary owner can enable the Compliance API directly in claude.ai.
2. Create the Claude Console organization at `platform.claude.com` with the same email address.
3. Link the pair under a shared parent.

*Assertions.*
- An Admin API key reads the Activity Feed.
- A Compliance Access Key reaches the chat, file, project, and session endpoints.

Enablement in both phases follows the process that production organizations use.